`webhook-id`, `webhook-timestamp` and `webhook-signature` are the three headers present on every webhook delivery from Claude Managed Agents (beta). For checking a delivery, each SDK other than C# offers a helper that verifies the signature and parses the event in a single step. It is called `unwrap()` in most languages, `Unwrap()` in Go and `verify()` in Rust. Two conditions make the helper report an error: an invalid signature, or a payload more than 5 minutes old.